**Cloud SQL SQL Server (Claude marketplace plugin)**

Cloud SQL SQL Server is a plugin listed in the Claude marketplace on claude.com, at https://claude.com/marketplace/plugins/cloud-sql-sqlserver. Its listing carries the label "Anthropic verified." The plugin's stated function fits in one line: "Connect to Cloud SQL for SQL Server." The plugin's name and the name of the service it reaches differ slightly: the plugin is written without "for," while the target is Cloud SQL for SQL Server.